**QuickBooks, PayPal and Square compared in the content-strategy skill**

The content-strategy skill in Anthropic's Small Business plugin builds a 30-day content brief from sales data. It pulls that data from whichever authenticated connector the user chooses: QuickBooks, PayPal or Square. The request is the same in all three cases. Claude covers the last 90 days, or the full history when less than 90 days exists, and extracts the product or service name, date sold, revenue and quantity. The connectors differ in setup and in their pitfalls.

| Connector | Business profile setup | How Claude fetches sales | Special handling |
|---|---|---|---|
| QuickBooks | Pre-flight check with `company-info` | Invoice line items via `profit_loss_quickbooks_account` | Never read the summary fields |
| PayPal | Not required | Merchant transactions via `list_transactions` | Rate limits |
| Square | Not required | Orders for each location | Location ID needed first |

QuickBooks alone has a pre-flight step. If `Industry` is missing or "Unknown", Claude asks the owner for the industry, which determines the right seasonality benchmarks, and stores the answer with `quickbooks-profile-info-update`. When reading results, Claude uses the rows or `monthlyBreakdown`, because the response's `totalExpenses` reports 0 against real rows.

With PayPal, a rate limit prompts a 30-second pause and a single retry. Should the block persist, Claude offers to switch to QuickBooks or Square, or to carry on with historical data it has already pulled.

Square orders cannot be fetched until the locations are known, so Claude first discovers them:

```
make_api_request(service="locations", method="list")
```